**Tunnel token rotation for MCP Tunnels on Helm: steps?**

Two tokens are involved in MCP Tunnels (private beta): the tunnel token you are rotating, and a Tunnels API token that you supply for the upgrade. First, increment `tunnel.tokenVersion` in your values file. Then generate a fresh API token from claude.ai → Organization Settings → Connectors → Tunnels API and run the upgrade with it:

```shell
read -rs API_TOKEN && export API_TOKEN

helm upgrade mcp-tunnel \
  oci://us-docker.pkg.dev/anthropic-public-registry/charts/mcp-tunnel \
  --version 0.1.0 \
  -n mcp-tunnel \
  -f values.yaml \
  --set api.token="$API_TOKEN"
```

Passing `api.token` matters because the setup Job is skipped on upgrades without it. When the upgrade completes, revoke the API token; Helm's release history retains values passed with `--set`.